`request_uri` is the value that the pushed authorization request (PAR) endpoint of Claude Platform OAuth (beta) returns, together with `expires_in`, in an HTTP 201 response. The app uses it in the next step, sending the person's browser to the authorization endpoint, which is the approval page. That URL carries only two parameters, the app's `client_id` and the returned `request_uri`:

```text
https://auth.claude.com/oauth/authorize?client_id=<your client ID>&request_uri=<value from PAR>
```